Ngozi is a solo founder with staging and live versions of her app, and she worries that a guided installer will point an automated error report at the live one without asking. She is preparing to set up the Sentry triage quickstart from `anthropics/claude-quickstarts`.

She needs `uv`, the `ant` CLI 2.0+, `jq` and Claude Code. She signs in once, and the `ant` CLI and the SDK share that login:

```bash
ant auth login
```

The alternative is putting only `ANTHROPIC_API_KEY` in `.env`.

The quickstart's `skill.md` tells Claude to list the organizations and projects she can access using the Sentry plugin's MCP tools, and to have her run `/mcp` and sign in if the plugin's `sentry` server is not authenticated. Claude is told to ask her to choose the target, not to infer a production project, and to ask before leaving the cron deployment active.